**Q: What's actually inside a `thinking` block from Claude Sonnet 5.6 if I leave all the settings alone?**

A signature and nothing readable. By default, Claude Sonnet 5.6 returns `thinking` blocks with no text, and two kinds of content stay hidden as a result. One is the model's reasoning. The other is progress updates, which the model writes between tool calls.

Text appears only when you set `display` in the thinking configuration. `"summarized"` gives summaries of the reasoning along with the progress updates. `"updates"` gives only a summary of each progress update and requires the `thinking-display-updates-2026-08-18` beta header. Even when a block has no text, a tool-use loop must still pass it back to the API unchanged.